Judging a creative approach can be just as difficult as coming up with it. In that case, Anthropic warns, an agent assigned to check another agent's work may fail to catch problems reliably. The reason is that a design with one producing agent and one checking agent takes for granted that producing and checking are skills that can be separated. Anthropic names this as one of the places where the generator-verifier pattern struggles.